The model name next to the send button in a Claude chat is the control for switching models. Clicking it opens a choice of models; the user either picks one or clicks "More models" to see additional options. This works at any point in a chat, and the new model applies starting with Claude's next response.